**`BetaOrganizationRateLimitValue`**

`BetaOrganizationRateLimitValue` is an object in the beta organization reference of the Claude API, documented on the Rate Limits page. It has two fields:

- `type: string` names the limiter type, meaning the kind of rate limit that the object describes.
- `value: number` gives the configured limit value for that limiter type.

Read together, the two fields state which limiter is meant and the number at which it has been configured.